**Where should the timestamp go in my refresh code?**

*I call `time.time()` after parsing the response and add `expires_in`. Python, customer tokens from Linked billing.*

Take it before the request goes out. For Linked billing (Claude Platform OAuth beta), stored expiry times count from when you sent the refresh, and the response's arrival time plays no part. Two values share that starting point: add `expires_in` for the customer's access token and `refresh_token_expires_in` for the refresh token.

```python
TOKEN_URL = "https://auth.claude.com/v1/oauth/token"

issued_at = int(time.time())
response = httpx2.post(TOKEN_URL, json=request, timeout=REQUEST_TIMEOUT)
body = response.json()
expires_at = issued_at + body["expires_in"]
refresh_expires_at = issued_at + body["refresh_token_expires_in"]
```

Error handling is omitted here. Don't add automatic retries to this call, because a late retry ends the customer's link.